`POST /v1/dreams/{dream_id}/cancel` is the Cancel a Dream endpoint of the Claude API's Dreams API, which is in research preview. It stops a dream whose status is `pending` or `running`. A dream is an asynchronous job that reads a memory store and past sessions, then writes a reorganized version of that memory store. The endpoint uses the POST method and identifies the job by the dream ID placed in the path.